Patrons type half-remembered book titles into a library catalog's search box, and Claude Sonnet 5.5 suggests the likely match. The developer wants answers with no deliberation first, copies an off switch from older code and receives a 400 error on every call.

The copied setting is the problem, because Claude Sonnet 5.5 rejects it:

```
thinking: {type: "disabled"}
```

Thinking is the reasoning the model does before replying, and on Claude Sonnet 5.5 it runs adaptively by default. The way to turn it off on this model is a different type:

```
thinking: {type: "between_tools"}
```

It should be sent at effort `high` or below. The model's default effort is `high`, which already qualifies. This fix is specific to the version: on Claude Sonnet 5.6, `between_tools` itself returns a 400 and thinking can't be turned off.